A developer at a small fitness studio is building an iPhone app for live coaching calls. She wants to design every screen of the call herself, with her own buttons and layout, and she wonders whether Claude has guidance for that kind of build.

The match is the `zoom-video-sdk-ios` skill. It belongs to the partner-built Zoom plugin in Anthropic's knowledge-work-plugins GitHub repository, a Claude plugin for planning, building and debugging Zoom integrations. This skill covers the Zoom Video SDK for native iOS apps. Its description says to use it when building custom iOS video sessions with three traits: full UI control, token-based session authentication, and event-driven media and participant flows. Her project is a native iOS app with a custom interface, which is the case the skill names. The skill file is at `partner-built/zoom-plugin/skills/video-sdk/ios/SKILL.md`.